**Sorbet rejects my messages as `Anthropic::MessageParam`**

*Our signatures use `Anthropic::MessageParam` and `MessageParam::OrHash`. Both broke with the new Claude Ruby SDK. What's the right type?*

Use `Anthropic::MessageParam::Variants`. In Ruby SDK v2 (Claude API version `2026-10-21`), `MessageParam` is a union of the user, assistant, and system message classes. For Sorbet this means that `Anthropic::MessageParam` used as a type no longer accepts an instance, and `MessageParam::OrHash` has been removed. `Variants` covers the three role classes, and every one of those classes has an `OrHash` of its own. For beta messages, the matching name is `BetaMessageParam::Variants`, under `Anthropic::Beta`.